# Remove, convert, recommend, flag: four kinds of migration action

The work of `/claude-api migrate`, which the `claude-api` skill uses to move a codebase to a newer Claude model, is easier to review once its actions are sorted by kind.

**Remove.** When the target is Claude Opus 4.8 or Claude Opus 4.7, `temperature`, `top_p` and `top_k` are deleted as breaking parameters. Beta headers go too, provided the target model doesn't require them; examples are `interleaved-thinking-2025-05-14`, `effort-2025-11-24` and `fine-grained-tool-streaming-2025-05-14`.

**Convert.** A `thinking: {type: "enabled", budget_tokens: N}` setting becomes `thinking: {type: "adaptive"}`, also as a breaking parameter change. Assistant-message prefill patterns become structured outputs where applicable. Beta client calls return to the standard client:

| Language | From | To |
| --- | --- | --- |
| Go | `client.Beta.Messages.New()` | `client.Messages.New()` |
| Java | `client.beta().messages().create()` | `client.messages().create()` |
| C# | `client.Beta.Messages.Create()` | `client.Messages.Create()` |
| PHP | `$client->beta->messages->create()` | `$client->messages->create()` |

The general form is `client.beta.messages.create()` to `client.messages.create()`.

**Recommend.** Effort calibration proposes where `output_config.effort` should start. For Claude Opus 5 the proposal is `high`, which is that model's default. For coding and agentic use cases on Claude Opus 4.8 and Claude Opus 4.7 it is `xhigh`.

**Flag.** Prompts can behave differently on the target model, so the skill draws attention to four categories: prompts for length control, for tool triggering, for subagents and for instruction following.